**Q: Where on disk does an agent save its files in self-hosted Claude Managed Agents, and can I fetch that folder over HTTP?**

The agent writes to the working directory of its sandbox, the environment where its tools run. With Kubernetes or Docker Compose running the sandboxes, the path is `/workspace`. You can't fetch it over HTTP from the platform, since no API serves the working directory.

Your route for moving files is set by whatever runs the sandboxes. Kubernetes and Docker Compose use attached Git repositories, uploads or `git push` by the agent, or the Files API. With a worker that you start, you read and write the directory directly. With a container that you start for each session, you mount a staged directory as the working directory.